The five effort levels of Claude Sonnet 5.5 are calibrated differently from those of Claude Sonnet 5, so the same level name yields a different amount of thinking. Effort is the control for token spending, `output_config.effort` in the Messages API. Do not reuse the Claude Sonnet 5 setting. Run a fresh effort sweep, meaning a test of the levels against your evals. The Claude API default on Claude Sonnet 5.5 is `high`, and it is the place to start unless the workload is agentic or latency-sensitive.